**Effort-specific behaviors of Claude Fable 5.1**

The effort setting, which trades off intelligence, latency and cost, brings two particular behaviors on Claude Fable 5.1. At `low`, the model calls search and retrieval tools less often, so it may answer from memory instead of searching. At `xhigh` and `max`, it can think for longer before writing a long deliverable. Such requests can take a long time or hit `max_tokens`, so leave room for long outputs at those two levels.